A new hire at a knitting-pattern generator is filling in the team wiki's standard fact sheet for each tool in the stack. One row reads "HIPAA status." The pattern agent farms out sizing calculations to helper agents, and she is unsure whether that capability needs its own answer, separate from the agent product as a whole.

One answer covers both. Claude Managed Agents is not eligible for HIPAA, and this applies to all of its sub-features. Multiagent orchestration, the beta capability that lets one agent coordinate with others in a session, is one of those sub-features.

The way the agent is configured makes no difference to the entry. Delegating to subagents, starting workflow runs or consulting an advisor model all fall under Managed Agents. She writes "Not eligible" in the row and notes that the feature uses the `managed-agents-2026-04-01` beta header.